# Tutorial: growing a one-shot Python call into a tool exchange with Claude

Start with a single Claude Messages API call in Python. The response's `stop_reason` says why generation ended, and the most frequent value, `end_turn`, marks a naturally completed answer.

```python
client = anthropic.Anthropic()

response = client.messages.create(
    model="claude-opus-5-6",
    max_tokens=1024,
    messages=[{"role": "user", "content": "Hello!"}],
)
if response.stop_reason == "end_turn":
    for block in response.content:
        if block.type == "text":
            print(block.text)
```

This version prints text blocks and does nothing more. In particular, it doesn't wait for async tool calls that are still running.

Adding tools introduces two further values, described here for requests without the Resumable Messages beta. With `tool_use`, Claude is calling a tool: run it and return what it produced. A server tool call whose result block is missing completes in a later response. With `pause_turn`, a server-tool loop has reached its iteration limit, and sending the assistant content back lets it continue.

After a calculator call, the history should look like this:

```python
messages = [
    {"role": "user", "content": "Calculate the sum of 1234 and 5678"},
    {
        "role": "assistant",
        "content": [
            {
                "type": "tool_use",
                "id": "toolu_123",
                "name": "calculator",
                "input": {"operation": "add", "a": 1234, "b": 5678},
            }
        ],
    },
    {
        "role": "user",
        "content": [
            {"type": "tool_result", "tool_use_id": "toolu_123", "content": "6912"}
        ],
    },
]
```

The `tool_use_id` repeats the `id` of the call, and the `tool_result` is the only block in that user message. Appending `{"type": "text", "text": "Here's the result"}` after it would be a mistake. The conversation would then show user text following every tool result, and Claude can follow that pattern by ending its turn with an empty `end_turn` response.